**A teammate told me compaction is completely off-limits with message threads. Is that right? Our agent loops get long.**

Not quite. Message threads, in beta on the Messages API (header `message-threads-2026-08-12`), accept exactly one form of compaction at a token threshold: the `compact_20260112` edit with `pause_after_compaction` set to `true` and no `instructions`. Set the flag explicitly, because it defaults to `false`.

That form works on the Claude API, Claude Platform on AWS, and Claude in Microsoft Foundry. Any other variant of threshold compaction, such as leaving `pause_after_compaction` at its default or adding `instructions`, returns a 400 error. Your teammate is correct about compaction on demand, a separate feature that threads don't support.